**Q: Can I make Claude tell me its approach before it touches my data in Claude Science? And for quick jobs, can I stop it doing that?**

Yes to both, and each takes only a request in the chat. Claude Science lets you ask Claude for a plan up front, before any work begins, and it also lets you ask Claude to skip the plan. For example, you could attach your data file and write, "Show me a plan before you run anything." For a small task you might write, "Skip the plan and make the figure." If you ask for neither, Claude may still offer a plan by itself ahead of long work or when a choice is yours to make.